Letting a conversation grow unsummarized for 45 requests cost $0.729 USD per session on Claude Haiku 5.5 when Anthropic measured it on October 21, 2026. Every way of summarizing along the way was cheaper: $0.075 USD when the summary started at 50,000 tokens, $0.082 USD at 90,000, and $0.272 USD at 150,000, the default. Those token counts are triggers for the Messages API's compaction at a token threshold. One caveat applies to the numbers: because the sessions held filler text, each summary ran only 184 to 640 output tokens.